A 5xx response from the Claude API is normally retried by the Anthropic TypeScript SDK, but the status code does not always have the last word. The response itself can say `true` or `false` about retrying, and the SDK then follows that value in place of the status. When another attempt does happen, the delay before it comes from the `retry-after` header or from a short exponential backoff. The header that overrides the status code is `x-should-retry`.